**Q: A teammate says the Claude Code CLI talks to VS Code over MCP, but `/mcp` shows nothing like that. Is my setup broken?**

Nothing is broken. The Claude Code CLI connects to VS Code through a local MCP (Model Context Protocol) server named `ide`, and the Claude Code VS Code extension runs that server for you. You don't configure it, so it's hidden from `/mcp`.

The hidden server still matters for policy. If your organization allowlists MCP tools with a `PreToolUse` hook, the hook has to account for the `ide` server's tools. Hooks see the two model-visible ones as `mcp__ide__getDiagnostics` and `mcp__ide__executeCode`.